**Kepler: Cited Financial Analysis in Claude**

Kepler is a plugin listed in the Claude marketplace. It links a user's Kepler account to Claude for two kinds of work, which its listing names as sourced financial analysis and model building. In this context, "sourced" means that a figure arrives with a record of where it came from.

The plugin's subject is the financials of public companies. Its answers are citation-backed and draw on three kinds of material: SEC filings, earnings transcripts and market data.

The listing is specific about how far the citations go. It states that Kepler returns verified figures and that every number is traced back at three levels:

1. The source document that contains the number.
2. The page within that document.
3. The line item where the number appears.

This description of verification and tracing is the listing's own claim about the product.

Kepler's intended users are financial analysts. The listing gives three examples of this audience: buy-side analysts, equity researchers and asset managers. It describes their work by the standard of accuracy involved, saying that the plugin is built for all workflows where "probably right" isn't good enough.